How many times did the agent hit the tool, and how long did each hit take? Devon, a backend engineer, has been answering that by scattering print statements through his handler and counting lines by hand.

The Python "Tool evaluation" recipe in the Claude Cookbook (September 2025) records both figures for every task. In the evaluation report, the Tool Calls field of a task entry is JSON keyed by tool name. Under each name sit `count`, the number of calls, and `durations`, a list with one duration per call. The photon energy task in the sample report showed this:

```json
{"calculator": {"count": 1, "durations": [8.845329284667969e-05]}}
```

A task with six calls lists six values under `durations`. Devon can read call volume and per-call timing from this field, separately from the Duration field that reports the task's time in seconds.